Renaming, archiving, or deleting a smart report, opening Manage access, and reporting on the entire organization or beyond an assigned set of groups, departments, or cost centers are all off limits to one kind of user in Claude Enterprise. The same user sees another person's report only after it is shared with them, yet can download and share their own reports with organization members just as an admin does. This user is a smart reports delegate.